`error.details.error_code` is the place in the response body where the Claude API's Enable API Key endpoint (`POST /v1/organizations/api_keys/{api_key_id}/enable`) reports its own error codes. Those codes are `org_api_key_limit_exceeded`, `workspace_api_key_limit_exceeded`, `api_key_requester_unconfirmed` and `sandbox_egress_restricted`. They are not the only possible failures, since this endpoint, like any method, can also return the general HTTP errors.